A CSV can be analyzed by Claude without its contents passing through the prompt. The approach is to upload it with the Files API, mount it in Anthropic's sandbox and pose a question in English; Claude then writes the analysis, Anthropic executes it, and the output, a short answer and a `container` id come back. Anthropic's `anthropics/cwc-workshops` repository demonstrates this in the Building blocks program `01_code_execution.py`, where editing `QUESTION` asks something else about the same file.

```bash
python 01_code_execution.py
```